**Saving my lead agent returns a 400. The lead sets `inference_geo` and the subagents don't. I figured they'd inherit it, so what's wrong?**

That mix is rejected. In Claude Managed Agents (beta), an agent pins its inference geography with `inference_geo` inside the `model` of its agent definition. For a multiagent setup there are two valid arrangements: the lead and every agent it lists all pin the same geography, or none of them pins one. The rule covers both `subagents.predefined_agents` and `workflows.predefined_agents`, and a mismatch in either list produces a 400 validation error.

The check runs when the agent is saved. It runs again when an override passed at session creation changes any of the pins, so an agent that saved cleanly can still fail at session creation because of an override.